A logistics company has rolled Claude Enterprise out to its dispatchers and planners, and the developer of its internal admin tool must decide whose spending cap to change. Her current method is to open members one by one and guess who matters.

Two APIs cover this in sequence. She starts with the cost endpoint of the Usage and Cost Analytics API, which reports the organization's spend across a date range and can group it by member. That report shows which people deserve a look. For each of them, she then calls `GET /v1/organizations/spend_limits/effective` in the Spend Limits API to read the limit that applies to that member.

The Spend Limits API is available to Claude Enterprise organizations only, not to Claude Console organizations. It requires an Enterprise Admin API key, with the `read:spend_limits` scope for this `GET` call. The cost endpoint requires `read:analytics`.